**Q: Quickest safe way to print a debug line from a stdio MCP server in Rust?**

Use `eprintln!` in place of `println!`. In a Model Context Protocol (MCP) server that uses the STDIO transport, text sent to stdout corrupts the JSON-RPC messages and breaks the server. `eprintln!` sends its text to stderr, so it leaves those messages intact:

```rust
// Bad (STDIO)
println!("Processing request");

// Good (STDIO)
eprintln!("Processing request"); // writes to stderr
```

The same prohibition covers `print!()`, which also targets stdout. For more than a stray message, the recommended practice for a Rust MCP server is a logging library such as `tracing` or `log` that writes to stderr or files and is configured to avoid stdout.